**Simplest setup seems to be allowing `/Users` in Claude Desktop on 3P and marking it read-only. Any downside?**

Avoid that. In `allowedWorkspaceFolders` for Claude Desktop on third-party (3P), list the folders that users work in, such as `~/Documents/Claude`, rather than the home folder or a folder that contains it, such as `/Users`. The home folder holds credentials and shell startup files, and Claude can read every listed folder whatever `mode` the entry sets, so read-only doesn't hide them. The write protection is also partial: setting `mode` to `ro` on a home folder keeps Claude from changing it in tasks in the Claude tab, but not in Code sessions.